**Account A-2201 (account-intelligence breakout)**

A-2201 is the deliberately tricky account in the account-intelligence breakout of the Python Claude Agent SDK workshop, `anthropics/agent-sdk-workshop`. Its usage metrics look healthy, but the account's executive sponsor has just left, and the churn-signals knowledge base flags that departure. A lazy prompt brings the agent to the conclusion "easy renewal". A thorough prompt brings it to "find a new champion first".